On Monday, Lena pushed a new token-lifetime setting to her publishing company's laptops. Some editors were asked to log in to Microsoft again, others noticed nothing, and she wonders whether the change landed.

Both outcomes are expected for the local Microsoft 365 connector, which Claude Desktop on 3P runs on each device. A change to the entry's `continuousAccessEvaluation` field, which sets how long Microsoft Graph tokens live and how fast they can be revoked, applies to tokens issued after the connector next starts, and users sign in again. Before Claude Desktop 4.29.0 there is no new sign-in, and a token that was already issued stays in use until it expires. An editor on such a version can select **Disconnect** and then **Connect** to sign in again immediately. Versions before 1.49585.0 ignore the field.